While setting up an agent for a logistics planning product, a developer wants to know which kinds of outside help the agent gets if nothing is specified, and whether those can be switched separately.

In Claude Managed Agents (beta), a `multiagent` block of type `multiagent_20261001` has three settings, each enabled or disabled on its own. The `workflows` setting turns on dynamic workflows, background programs that run many agents. It defaults to enabled and takes up to 20 agents in `workflows.predefined_agents`. The `subagents` setting allows delegation to listed agents and to agents that the agent defines itself. It also defaults to enabled, with up to 20 agents in `subagents.predefined_agents`. The `advisor` setting provides a model to consult for guidance. It defaults to disabled and takes a `model` with no agent list. Amazon Bedrock offers neither this type nor advisor models.